# Code review: a Claude apps gateway `oidc` block for Keycloak

This draft `gateway.yaml` fragment connects the Claude apps gateway to Keycloak. In this deployment Keycloak sits behind corporate PKI and a proxy that rewrites the issuer host, signs id_tokens with ES256, and uses a broker flow.

```yaml
oidc:
  issuer: https://sso.example.com/realms/dev
  client_id: claude-gateway
  client_secret: ${OIDC_CLIENT_SECRET}
  ca_cert_pem: /etc/gateway/idp-ca.pem
  discovery_url: https://proxy.example.com/realms/dev/config
  groups_claim: resource_access.gateway.roles
```

**`ca_cert_pem` holds a path.** The field expects the PEM-encoded CA certificate itself. Load the mounted file with `${file:/etc/gateway/idp-ca.pem}`. Note its reach as well: for requests to the identity provider (IdP) only, this certificate replaces all other trusted CAs.

**`discovery_url` is the right field with an invalid value.** It fetches the discovery document from the given URL instead of deriving the location from `issuer`, which suits a host-rewriting proxy. Its path must contain `/.well-known/`.

**`groups_claim` uses dots.** The accepted forms are a flat key (default `groups`, or `roles` for Microsoft Entra app roles) and an RFC 6901 JSON Pointer for nested claims.

**Two fields are missing.** The expected signing algorithm defaults to `RS256`, so an IdP that signs with ES256, PS256, or EdDSA needs `id_token_signed_response_alg`. Keycloak broker and token-exchange flows also need their extra `azp` (authorized party) values listed in `additional_authorized_parties`, which adds accepted values beyond `client_id`.

The changed and added lines:

```yaml
  ca_cert_pem: ${file:/etc/gateway/idp-ca.pem}
  discovery_url: https://proxy.example.com/realms/dev/.well-known/openid-configuration
  groups_claim: /resource_access/gateway/roles
  id_token_signed_response_alg: ES256
  additional_authorized_parties:
    - broker-client
```